The pitch-deck skill belongs to the pitch-agent plugin in Anthropic's anthropics/financial-services GitHub repository, where it is defined at `plugins/agent-plugins/pitch-agent/skills/pitch-deck/SKILL.md`. It populates investment banking pitch deck templates with data taken from source files. Its description names the situations that call for it: a user provides a PowerPoint template to fill in, has Excel or CSV data to put into slides, mentions populating or filling a pitch deck template, or needs data transferred into existing slide layouts. The description also rules out one use: "Not for creating presentations from scratch."